**Does context editing work on bedrock-runtime and on Google-managed Claude, or only on some variants? And what's its ZDR status?**

Both are covered. Context editing is in beta on Amazon Bedrock, including bedrock-runtime, and on Claude Models on Google Cloud in both the Anthropic managed and Google managed forms. The beta also runs on the Claude API, Claude Platform on AWS and Microsoft Foundry. Its beta header is `context-management-2025-06-27`.

As for zero data retention (ZDR), context editing is eligible, with the caveat that restrictions apply to Covered Models. The context edits themselves, tool use clearing and thinking clearing, are applied in real time.